Marcus runs two Claude API agents for an online bookstore. One counts how many orders across hundreds of pages shipped late. The other looks up a single order and its return policy. He wants both faster and wonders whether one technique covers them.

Programmatic tool calling, in which the model writes a script that makes the tool calls from a code execution container, fits only the first. It helps latency most when a job ends in a sum, a filter, or a count, which code does better than the model. The second agent makes a few calls with small results, which doesn't justify the fixed overhead of starting a container and writing a script. The Claude Cookbook on latency optimization (November 2, 2026) left the feature out of its final sweep for that reason. Marcus should also skip it when the model must read each result before choosing the next call.